Hana maintains an open-source mapping library. Her repository's settings name the project's own plugin marketplace, and that works well on her laptop. When she opens the same repository in an Anthropic-hosted Claude Code cloud session, the marketplace isn't there, and she suspects a typo in the settings.

The settings aren't the problem. `extraKnownMarketplaces` is the setting that says which marketplaces should exist. An Anthropic-hosted cloud session doesn't add the marketplaces that a repository lists under it. Adding them requires the workspace trust dialog, the prompt where a user accepts a folder as trusted, and the cloud session doesn't show that dialog.

Cloud sessions do receive plugins by another route. A plugin that Hana turns on for her claude.ai account downloads when she starts a cloud session and loads there as `<name>@synced`, with no marketplace involved.